The `root-cause-capa` time-alignment reference in Claude for Manufacturing treats shift boundaries as part of time alignment. A cross-midnight shift belongs to one production day, and which day is a per-plant rule captured during `onboarding`. If the rule is wrong, clustering by shift silently inverts: night-shift events land on the wrong day, and the pattern check reports a difference between shifts that is really a difference in bookkeeping.